Once a policy has been tuned on live traffic, a Claude Enterprise organization will want its AI security server's denials to count. In Inference hooks, denials are ignored as long as **Mode** stays on **Shadow mode**. The way out is the same **Mode** setting: choose **Allow the request** or **Block the request** instead. Either choice exits shadow mode, and verdicts take effect again provided enforcement (**Enforce verdicts**) is on; with that switch off, the server is never contacted.